**Q: My agent sends a pile of tools plus a few MCP servers, and I count tokens before every call. What tool-related failures should my error handler know about?**

Five codes on the Claude API's beta `POST /v1/messages/count_tokens` endpoint concern tools or MCP servers, and each arrives as the value of `error.details.error_code` in the response body. Four use HTTP status 400: `available_tools_limit_exceeded`, `tool_name_conflict`, `tool_reference_unresolved` and `mcp_server_name_invalid`. The fifth, `organization_mcp_servers_disabled`, uses HTTP status 403, so a handler that only inspects 400 responses will miss it. Tools are passed in the `tools` body parameter and MCP servers in `mcp_servers`, which holds at most 20 items. General HTTP errors can occur too.